**Teleport and compacted cloud sessions**

Teleport, run with `claude --teleport`, copies a Claude Code cloud session's conversation into your terminal, with one exception. If Claude Code has compacted the session, meaning it summarized earlier messages, as it does automatically in a long session, those earlier messages aren't copied. Claude continues from the summary instead. To read the originals, scroll up in the cloud session on claude.ai or in the Claude mobile app.